A build engineer, Sofia, knows which command-line options she wants for her AI coding tool. In a workflow file there is no command line to type them on, so she is unsure where they belong.

With the Claude Code Base Action, Claude Code CLI flags go in the `claude_args` input. The README's examples set the allowed tools in a single quoted line:

```yaml
claude_args: '--allowedTools "Bash(git:*),Read,Glob,Grep"'
```

When there are several flags, the examples switch to a YAML `|` block, which holds multi-line text, and put one flag on each line:

```yaml
- name: Run Claude Code with limited turns
  uses: anthropics/claude-code-base-action@beta
  with:
    prompt: "Your prompt here"
    claude_args: |
      --allowedTools "Bash(git:*),Read,Glob,Grep"
      --max-turns 5
    anthropic_api_key: ${{ secrets.ANTHROPIC_API_KEY }}
```

Sofia can begin with the one-line form and move to the block when she adds a second flag.